One day is the longest wait between the moment a Claude Enterprise organization adds its own key and the moment that key is in effect. Content created on the date of the addition carries a side effect, in that search might miss it until someone next updates it. A chat started that afternoon is an example of content that might not be found. Both the wait and the possible search gap come with setting up a customer-managed encryption key (CMEK).